The QuickDesign skill in anthropics/claude-plugins-community has a default for documentary or casual UGC (user-generated content style) multi-segment videos: all segments share the same framing, for example "Medium shot framing chest-up, eye-level" in every segment. Cardinal rule #10 in its SKILL.md says not to change camera angle or distance between segments unless the user explicitly asks. The skill reasons that a street interview, kitchen demo or founder POV reads as one camera point, where the cut is the gesture or line, not the angle.